The list of thumbnails in Claude Slides, Claude's presentation editor, is reached by pressing F6 until focus arrives there. In the list, Left arrow and Right arrow move between slides and show each one in the editor as you go. Home and End go to the first and last slide, and Return (Enter on Windows) moves you onto that slide in the editor. Delete or Backspace on a thumbnail deletes the slide right away, though a deck keeps at least one slide. Cmd+Z (Ctrl+Z on Windows) brings it back.